The settings screen of a white-label greeting card writer needs a dropdown for where Claude generates the text. Its developer has sketched a long list of countries and wants to know which strings to send.

The dropdown needs just two entries. In the Claude Messages API, the `inference_geo` parameter, which controls where model inference runs for a request, takes these values:

| Value | Meaning |
| --- | --- |
| `"global"` | The default. Inference can run in any available geography, for optimal performance and availability. |
| `"us"` | Inference is confined to US-based infrastructure. |

The parameter works on Claude 4.6 and later models, such as `claude-haiku-5-5`, and causes a 400 error on earlier ones. Price differs between the options: `"global"` uses standard pricing, while `"us"` costs 1.1x the standard rate for input tokens, output tokens, cache writes and cache reads.